# Decision Guide: Should My Inference Hooks Server Trust This Request?

Inference hooks (Claude Enterprise only) send governed requests to your AI security server, an HTTPS service that returns verdicts. These questions settle whether an incoming request came from Anthropic.

**Are the signature headers absent?** Look for `webhook-id`, `webhook-timestamp` and `webhook-signature`, the three Standard Webhooks headers. Match their names case-insensitively before concluding that they are missing, because a proxy can change the lowercase names that Anthropic sends.

If they really are absent, reject the request. Enabling Inference hooks requires a signing secret, and once it exists Anthropic signs everything. That includes the connection test, since setup generates the secret before the first test. The one exception covers organizations that enabled Inference hooks before the secret was required. Their requests stay unsigned until an administrator generates a secret, so accept unsigned traffic only until the administrator confirms that it exists.

**Is the timestamp fresh?** `webhook-timestamp` is a decimal string giving the signing time in Unix seconds. Reject it when it differs from your clock by more than 5 minutes, whether earlier or later.

**Does the signature match only the previous secret?** During a rotation switchover, accept it. Rotation cuts over immediately, yet requests signed with the old secret can keep arriving for about a minute, plus whatever was already in flight. Check against both secrets in that period.

**Have you seen this delivery before?** `webhook-id` uniquely identifies the delivery and equals `request_id` in the body. Use it as an idempotency key.